**Glossary: Files API terms for Claude Managed Agents**

The SDK calls below are in TypeScript form and sit under the `client.beta.files` namespace.

**Files API.** The set of endpoints that carries files to and from a Managed Agents session. Traffic runs both ways: a developer uploads files that sessions use as resources, and later downloads files that the agent wrote.

**Outputs directory.** The path `/mnt/session/outputs/`. Files that the agent saves there are the ones a developer downloads through the Files API.

**Collection path.** `/v1/files`, with no file ID in it. The HTTP method selects the operation. A `POST` is an upload, written `client.beta.files.upload({ file })` in the SDK. A `GET` is a listing, written `client.beta.files.list(...)`.

**`scope_id`.** An optional query parameter on the listing, as in `GET /v1/files?scope_id=...`. It limits the results to what one session wrote to the outputs directory. The SDK form is `client.beta.files.list({ scope_id, betas: ["managed-agents-2026-04-01"] })`.

**Metadata.** Information about a file, as opposed to the file's content. It comes from `GET /v1/files/{id}`, or `client.beta.files.retrieveMetadata(id)`.

**Content.** The file itself. The path gains one more segment, `GET /v1/files/{id}/content`, and the SDK call `client.beta.files.download(id)` returns a `Response`.

**Delete.** The removal of one file, identified by its ID. The request is `DELETE /v1/files/{id}`, on the same path that serves metadata, and the SDK equivalent is `client.beta.files.delete(id)`.

Three paths therefore cover five operations: two on the collection, two on `/v1/files/{id}`, and one on `/v1/files/{id}/content`.